To see what a machine can offer an nf-core pipeline, `nproc` reports CPUs, `free -h` reports memory and `df -h .` reports disk. To cap what the run uses, flags such as `--max_cpus 8 --max_memory '32.GB' --max_time '24.h'` set limits on CPUs, memory and time. Both sets of commands make up the resource management advice in the troubleshooting reference of the nextflow-development skill, from Anthropic's bio-research plugin.